`mount_path` is an optional field on the `file` resource of a Claude Managed Agents (beta) session, the resource that mounts a file uploaded through the Files API. When the field is set, its value should be an absolute path, which is rooted under `/mnt/session/uploads/`, and any parent directories in it are created automatically. When the field is left out, the file is placed at `/mnt/session/uploads/<file_id>`, named after its ID.